Family historians using a genealogy chat often pause to dig through a box of letters, and the server's copy of the conversation lapses. The developer began writing a separate "restore" request alongside the "start" request.

One request serves both purposes. With message threads (Messages API beta), a first turn and a replay, meaning a re-send from your own copy, are identical: the full conversation in a new thread. Python code that sends `thread` itself tells them apart with a flag:

```python
reply = client.beta.messages.create(
    model="claude-opus-5-6", max_tokens=16000, cache_control={"type": "ephemeral"},
    system=SYSTEM,
    messages=history + new_messages,
    thread={"type": "create"},
    betas=["message-threads-2026-08-12"],
)
replayed = previous_id is not None
```

If `previous_id` already held a response `id`, the create was a replay. After any successful continue request, set `replayed = False`. The flag matters later: `thread_not_found` on a continue directly after a replay means threading should be turned off for that conversation.